`external_key_id` is the workspace field that shows which customer-managed encryption key a Claude Platform workspace uses, and it drives the per-workspace check of a key. List your workspaces with `include_default=true`, then pick out those whose `external_key_id` equals the key's ID, such as `ekey_011CZkZFr7KpXc4nMgSvQh3w`. Finally, send a Messages API request in each of them, using an API key that can act in that workspace.